**Q: I believe the legal hold refresh in the litigation-legal intake defaults to six months after issuance. Do I have that correct, and is it fixed?**

The default is right, and it is not fixed. In the `/matter-intake` skill of the litigation-legal plugin (anthropics/claude-for-legal), the next refresh date for a legal hold defaults to six months from issuance and is adjusted per matter. The skill's example log row shows a hold issued on 2026-02-15 with its next refresh on 2026-08-15.

The legal hold step first asks whether a hold has been issued. When the answer is yes, it records the date, the scope and the custodians as a list of names, and asks for the hold notice as a seed document.